**"Losing state"**

"Losing state" is the failure mode in which an interrupted eval hill-climbing session on a Claude-powered app cannot be continued where it stopped. The standard to meet is that a new session can read `_state.json` and the per-round `vN/` directories and pick up exactly where the previous one left off. Meeting it depends on timing: state is written after every round, and not saved up for the end of the loop.